**Two accepted shapes for `system` in the Claude API**

`system` supplies the system prompt to `client.messages.create`, and it takes either a plain string or a list of text blocks. The string shape pairs naturally with automatic prompt caching, where `cache_control` sits at the top level of the request. The list shape is what manual prompt caching uses, since a text block can hold a `cache_control` key of its own. Both are shown here in Python:

```python
# String form
system = "You are an expert on this large document..."

# List form with its own cache_control
system = [{
    "type": "text",
    "text": "You are an expert on this large document...",
    "cache_control": {"type": "ephemeral"}
}]
```